A task finishes, but the expense report or spreadsheet Claude produced isn't in the folder you looked in. Go back to what Claude said on completing the work and read the output location it named. Also verify that Claude was given the file access permissions the job required. Those two checks are the troubleshooting steps for misplaced files in Claude Cowork, the multi-step task feature on paid Claude plans.